The clinical-trial-protocol skill from Anthropic's anthropics/life-sciences repository requires re-consent when a protocol is amended with new risks. In that case the amended informed consent form (ICF) is submitted to the institutional review board (IRB). Both groups of participants then sign the updated form: those who are currently enrolled and those who newly join the study.